Before starting setup, a startup founder named Elise wants assurance that answering a few questions won't fill her environment with add-ons she never chose. The Legal Builder Hub plugin's cold-start-interview skill leaves that decision with her. After the interview maps her profile to a starter pack, the recommended first set of community legal skills, it tells Claude to show the SKILL.md description of each recommended skill and let the user pick. The instruction is explicit: "don't install anything without a yes."

This fits the plugin's security posture. Its README says that installed community skills run with the user's access to client data, matter files and the team's playbook, and that the hub treats every install and every update as a trust decision. Elise reads each description and approves the skills she wants, and only those are installed.